Workspace separation is the general method for keeping Claude Managed Agents (beta) workloads of different trust levels apart. Each workload is limited to a single workspace: where possible through a Workload Identity Federation rule enabled only in that workspace, otherwise through an API key scoped to it. A workload with access to several workspaces can act in any of them. Claude Models on Google Cloud (Anthropic managed) needs a wider boundary. IAM roles there span all workspaces in a project, so the split has to be made with separate Google Cloud projects.